A maintenance engineer needs one torque specification from a very long equipment manual. He does not want the whole manual read at once just to locate a table and look at the diagram next to it.

PDF Tools, a plugin in the Claude marketplace, works on documents in pieces. Its listing describes using page-bounded reads, text search, page renders and region renders "instead of one brittle all-document operation." A page-bounded read covers only a chosen range of pages, and a render is an image of a page or part of one.

For the engineer, `search_pdf_text` finds the term and returns snippets with page numbers. `read_pdf_pages` then reads that specific page range. To see the diagram, `render_pdf_page` produces an image of the full page, and `render_pdf_region` produces an image of a bounded area of it.